A checkout-testing tool has Claude walk through an online shop while the developer's code returns full-resolution page captures. Short test runs pass. Long runs fail partway through with a rejected request, although the captures are the same size as before.

Two image limits apply to the browser use tool (`browser_toolset_20260801`) on the Claude API. Each `image` in a result must fit the model's image size limits. Once the request holds more than 20 images, a stricter per-image limit applies, and the count includes screenshots and `zoom` images in earlier results. That second limit explains how a capture accepted early in a session can be too large later.

Exceeding either limit causes an `invalid_request_error`, because the API doesn't downscale toolset images. The application has to resize screenshots itself before returning them, and for long test runs it should size them to fit the stricter limit.